**Postmortem: a per-message thinking budget on Claude Opus 4.5**

*Background.* A tutoring app called `claude-opus-4-5-20251101` on the Claude API with extended thinking, which sets a fixed thinking budget in `budget_tokens`. It used prompt caching and did not send the interleaved thinking beta. An engineer tried varying effort to get deeper thinking, then learned that the budget sets thinking depth under extended thinking. On Claude Opus 4.5, effort shapes the entire response and works together with the budget. The engineer then added code that picked a new budget for each student message.

*What went wrong.*

1. Cache hits dropped to zero whenever the budget changed. `budget_tokens` is part of the cached prompt, so each new value made the cached messages miss.
2. Short messages received a budget of 512 and failed with a 400: `thinking.enabled.budget_tokens: Input should be greater than or equal to 1024`.
3. Long messages received a budget of 8,000, the same as `max_tokens`, and failed with a 400 beginning "`max_tokens` must be greater than `thinking.budget_tokens`". Without interleaving in effect, an equal or larger budget is rejected.

*Resolution.* The app now chooses a budget when a conversation opens and reuses it for every request in that conversation. The value is never below 1,024 and stays under `max_tokens`:

```json
{
  "max_tokens": 8000,
  "thinking": {"type": "enabled", "budget_tokens": 4096}
}
```

Conversations that need a budget of 8,000 or more get a larger `max_tokens`, since raising that limit and lowering the budget are both valid fixes for the third failure.